**Interactive connectors in Claude**

An interactive connector lets a person work in a connected service, such as a task tracker or an analytics tool, without leaving a conversation with Claude. When the person asks for something the connector can show, Claude displays an app from that service in the conversation, and the person can click, filter, or edit in it. Asking about a project, for example, can bring up a task tracker's project board, where tasks can be checked off. Some selections made in the app take effect in the service immediately, so it helps to know beforehand which actions ask for approval.